A developer planning to call Claude Opus 5.6 or Claude Sonnet 5.6 on Bedrock will find preserved thinking listed under only one of the two Bedrock offerings. The same holds for Claude Mythos 5.1, Claude Mythos 5.2, and Claude Fable 5.2. For these five, the feature that decides whether returned reasoning is usable in Messages API requests appears on Amazon Bedrock (bedrock-runtime) and is absent from the plain Amazon Bedrock listing.